**Eligible end customer: the two routes to ZDR**

An eligible end customer, for zero data retention (ZDR) on the Claude Platform models that the eligibility check covers, is a customer that has a direct agreement with your company and qualifies in one of two ways. It appears on Anthropic's eligibility list, or it meets criteria that Anthropic approved in writing. Don't start serving anyone else with ZDR.